**About five turns per task**

More than about five turns per task in production, or a query mix that skews complex, signals that a more capable model may finish sooner than one with quicker tokens. Efficient planning and tool calling remove turns, and the turns saved often make up for slower output. The result varies with each deployment's traffic, which is why the model is picked by sweep instead of by rule. Ali Shazal and Matthew Koen make this case under "Increase model intelligence" in Anthropic's "A guide to the anatomy of effective commerce agents."